**Where a self-hosted Claude Code session is routed**

A Claude Code cloud session bound for your own infrastructure isn't directed at one particular runner process. It goes to a named group of runners, and that group is what Claude Code self-hosting calls an environment. Management is divided between two places: runners are started and looked after by you on your infrastructure, while environments live on the **Cloud environments** page of claude.ai admin settings. This applies to Team and Enterprise organizations using the self-hosted environments public beta.